`max_tokens` has to be sized for more than the summary text on an on-demand compaction request, the Claude API beta call (`compact-2026-09-04`) that sends `"compaction": {"type": "summarize"}`. It limits the whole call, counting any thinking that happens before the summary. If the call reaches the limit, no summary is returned. SDK spellings vary: Java and PHP use `maxTokens`, while C# and Go use `MaxTokens`.